**Q: Our memos go through rounds of comments and redlines. Does Claude in Word cope with that, and can it write from more than the text on the page?**

Both are supported. Claude in Word, part of the Claude add-in for Microsoft 365, drafts, revises and reformats in place, and it works with comments and tracked changes. To ground a draft, it can pull context from connected sources. An executive summary shows this well:

```text
Draft the executive summary based on the body of this memo and the source data referenced in the appendix.
```

That request has Claude draw on two things, the memo's own body and the source data that its appendix points to.